**When a network read in Claude Code shows no prompt**

A read of a path that reaches another computer, such as `\\server\share\file` or `/net/fileserver/notes.txt`, doesn't always produce a prompt in Claude Code, and the permission mode explains the outcome. If the read was denied without any question, that matches `dontAsk` mode, which turns the prompt into a denial. If the read went ahead unprompted, two situations permit that: an interactive terminal session in plan mode where bypass permissions are available, or a session in `bypassPermissions` mode.